A developer on Claude Platform finds that a Claude Managed Agents session no longer takes new messages, and that the same workspace refuses to start another session. Both behaviors are expected after Enterprise Frontier Safeguards (EFS) has been turned on for that workspace. New Managed Agents sessions are among the features that an EFS workspace refuses, and they are not the only one.